**`image.*` values in cma-sandboxes**

`image.registry` and `image.tag` control where the `cma-sandboxes` Helm chart (anthropics/anthropic-cli) gets its two container images. Unless those values say otherwise, the images come from `us-docker.pkg.dev/anthropic-public-registry/sandboxes` at the chart's own version. Two further values, `image.dispatcherDigest` and `image.sandboxDigest`, pin the images by digest, one for the dispatcher image and one for the sandbox image.